**For `clear_thinking_20251015` on the Claude API, how do I control how much thinking survives? And do I need a token threshold?**

The `keep` setting decides it. This context editing strategy clears thinking blocks left over from extended thinking, and it can be set to retain just the last turn's thinking:

```python
{"type": "clear_thinking_20251015",
 "keep": {"type": "thinking_turns", "value": 1}}
```

To preserve every thinking block for maximum cache hits, use `"keep": "all"` instead. A trigger is optional for this strategy, because clearing is based on the `keep` value. The entry goes in the `edits` list of `context_management`. The Claude Cookbook tutorial for Claude Sonnet 4.6, dated May 22, 2025, described context management as beta (flag `context-management-2025-06-27`) and required thinking to be enabled for this strategy.